Whether a goal can be controlled through the prompt decides whether Anthropic's prompting guidance is aimed at it. A developer with a list of success criteria for a Claude application can sort them by that test. Those that respond to prompt changes are the subject of Anthropic's prompt engineering guide, which restricts its focus to them. The others may call for a different fix, such as a change of model when the trouble is speed or price.